A wealth adviser has a client who holds a large position in a retailer. He wants one place to see what the market expects from the quarter and where the preview's own numbers differ, without hunting through several pages.

The earnings-preview-single skill, in the S&P Global plugin in the GitHub repository anthropics/financial-services, puts this on page 2 in a single Consensus Estimates Table, labeled as a figure. Its columns are Metric, Consensus, Our Estimate and y/y Change, where y/y means year over year. Its rows are Revenue, EPS, Gross Margin and Operating Income, plus 2-3 company-specific KPIs (key performance indicators) that the Street cares about for that company, such as comp sales, eCommerce growth or membership revenue. The skill makes this the only guidance and estimates section and tells Claude not to repeat estimate data elsewhere.